# Four settings that reach further, or less far, than they appear

Administering Workload Identity Federation (WIF) through the Claude Admin API requires a token with the `org:admin` scope. Each setting below has an effect on that access which its appearance does not suggest.

**An exported token may go unused.** Exporting `ANTHROPIC_AUTH_TOKEN` is not enough when `ANTHROPIC_API_KEY` is also set, because the Anthropic SDK and the `ant` CLI then use the key. Run `unset ANTHROPIC_API_KEY` before an interactive admin sign-in. From then on, both clients in that shell send the exported token on each call, whatever profile is active.

**A named profile does not stay in one shell.** `ant auth login --profile admin --admin` adds `org:admin` to the usual scopes, which permits changes across the organization rather than in one workspace. It also makes `admin` the active profile everywhere, so clients in other shells that follow the active profile can act as admin until you switch back. Run `ant profile list` beforehand, note the entry with the asterisk, and restore it at cleanup.

**A repository wildcard covers more than your branches.** On a GitHub Actions rule, the `subject_prefix` value `repo:my-org/my-repo:*` matches `pull_request` runs, fork-triggered ones included, which lets anyone who can open a pull request mint an `org:admin` token. A value without the trailing `*` is an exact match, so pin a protected branch: `repo:my-org/my-repo:ref:refs/heads/main`.

**A workspace flag misses the exchange.** A rule enabled for all workspaces or more than one is the only kind that needs `ANTHROPIC_WORKSPACE_ID`, and the `org:admin` endpoints ignore the binding anyway. The `ant` flag `--workspace-id` never reaches the token exchange. Unlike the SDK, the CLI needs a federation profile with `workspace_id`, selected through `ANTHROPIC_PROFILE`.